Where a new hire is based affects both their compensation and their benefits, according to Anthropic's `human-resources` plugin in the `anthropics/knowledge-work-plugins` repository. For that reason, its offer-letter workflow lists location as one of the inputs it needs, alongside role, level, pay, start date and hiring manager. The workflow that asks about location on these grounds is the `/draft-offer` command.